For a quarterly review, an operations analyst wants only the agents that were made during the quarter. He also needs to know whether one made at the exact cutoff moment will be counted.

The `anthropic_beta_bedrock_agents` data source in the Anthropic Terraform provider (public beta) filters by creation time with two optional string arguments. `created_at_gte` returns agents created at or after the given time, and `created_at_lte` returns agents created at or before it. Both bounds are inclusive, so an agent created exactly at either cutoff satisfies that bound.

```hcl
variable "quarter_start" {
  type = string
}

variable "quarter_end" {
  type = string
}

data "anthropic_beta_bedrock_agents" "quarter" {
  created_at_gte = var.quarter_start
  created_at_lte = var.quarter_end
}
```

Because the bounds include their endpoints, he should not reuse one quarter's end time as the next quarter's start time unless he accepts that an agent created at that instant matches both reports.